# Four misconceptions about credentials in the upgraded Anthropic SDKs

The corrections below hold for the Anthropic C# SDK v13, Go SDK v2 and Java SDK v3, the releases that use Claude API version `2026-10-21` and hold one credential per client.

**"Setting both `ANTHROPIC_API_KEY` and `ANTHROPIC_AUTH_TOKEN` is an error."** It produces a warning. When code passes no credential and both variables are set, the API key is used and the SDK warns once. C# prints to stderr, Java prints to `System.err`, and Go logs the message.

**"Environment variables beat a profile that I name in C#."** In v13 the named profile comes first. `AnthropicCredentials.Resolve(profile: "name")` gives back that profile's credentials even on a machine where `ANTHROPIC_API_KEY` or `ANTHROPIC_AUTH_TOKEN` is set.

**"`WithOptions` can change the key of any C# client."** `WithOptions` copies a client with modified options, but the cloud platform clients are an exception for credentials. The Bedrock, Bedrock Mantle, Foundry, Google Cloud and AWS clients, along with `AnthropicVertexClient`, settle how they authenticate when they are built, and most of them use the `Authorization` header for it. Their releases that depend on v13 ignore an `ApiKey` or `AuthToken` supplied through `WithOptions`. A different key for `AnthropicAwsClient` means constructing another client with `ApiKey` in `AwsClientOptions`.

**"Go code still needs `option.WithConfigQuiet` to keep the log clean."** That option suppressed a warning that v1 logged. Version 2 no longer logs it, which makes `option.WithConfigQuiet` equivalent to `option.WithConfig`. The quiet form is deprecated, so write `option.WithConfig`.